**Collecting an agent's text into one string (Rust)**

Suppose a Rust program wants a transcript of what the agent wrote during a Claude Managed Agents session, a beta feature. The text is two levels down: the stream event holds a list of content blocks, and the text blocks hold the strings. Match the `AgentMessage` event, loop over `message.content`, keep the `BetaManagedAgentsAgentMessageContentBlock::Text` blocks and append each `block.text`.

```rust
use anthropic::types::beta::sessions::events::{
    BetaManagedAgentsAgentMessageContentBlock as Block,
    BetaManagedAgentsStreamSessionEvents as Event,
};

let mut transcript = String::new();
while let Some(event) = stream.try_next().await? {
    if let Event::AgentMessage(message) = event {
        for block in message.content {
            if let Block::Text(block) = block {
                transcript.push_str(&block.text);
            }
        }
    }
}
```